An engineer who maintains document automation scripts dislikes reading code padded with long names, repeated steps and progress messages. He wonders how to state that preference once so he need not repeat it in every request to Claude. A model for this appears in the example DOCX skill, shown in Anthropic's November 19, 2025 article "How to create Skills". Skills are custom instructions in a SKILL.md file, and the article says they can standardize outputs that would otherwise need repeated explanation. The DOCX skill has a short part called "Code Style Guidelines", marked IMPORTANT, that applies when Claude generates code for DOCX operations:

```
- Write concise code
- Avoid verbose variable names and redundant operations
- Avoid unnecessary print statements
```

The engineer can put the same lines in the instructions of his own skill.